Tree size 0 in a held checkpoint (a signed commitment to the log's entries) means that the checkpoint describes an empty log. A verifier of the Access Transparency transparency log (beta, Compliance API) in that position needs no consistency proof, since any log is an extension of the empty one. It adopts the latest checkpoint directly. Passing 0 to the consistency endpoint would not work anyway, as a `from` below 1 returns `400`.